**Every Workload Identity Federation example I find uses Python's `identity_token_provider`. I write Go on Google Cloud. Must I code the token exchange against the Claude API myself?**

No. The Anthropic Go SDK takes `option.WithFederationTokenProvider()` and then runs the exchange and the refresh loop for you. The option has a different name in each SDK:

| Language | Option |
|---|---|
| Python | `identity_token_provider` |
| TypeScript | `identityTokenProvider` |
| PHP | `identityProvider` |
| C# | `IdentityTokenProvider` |
| Go | `option.WithFederationTokenProvider()` |
| Java | `IdentityTokenConfig` |
| Rust | `.identity_token()` |

Where the option takes a token provider, pass one that returns a fresh Google identity token from the metadata server. The SDK trades that token for a Claude API access token.